**Bedrock Mantle provider: supported authentication**

The Bedrock Mantle provider in Claude Desktop on 3P (Claude Desktop using a third-party inference provider) accepts one kind of credential, a bearer token. Mantle is Amazon Bedrock's Anthropic-native API surface. This provider offers no in-app AWS sign-in and does not support named AWS profiles. An organization that needs each user to authenticate through IAM Identity Center should choose the standard Amazon Bedrock provider instead of Mantle.